"Custom Skills Development" is Notebook 3 of the Claude Skills Cookbook, located at `notebooks/03_skills_custom_development.ipynb`. It teaches developers to create their own specialized skills for Claude. The examples are a financial ratio calculator, a company brand guidelines skill and a financial modeling suite, the last of which is marked as advanced. The notebook also addresses best practices and security considerations.